Build once, check that it works reasonably well, then deploy it across many different tasks: that prospect draws developers to one particular way of using Claude. It has a price, because both reliability and cost suffer significant drawbacks under this design. The design is the agent, in which Claude receives tools and a goal and decides how to combine the tools. Both the appeal and the caution are taught in Claude Academy's course on Claude with Google Cloud's Vertex AI.